**What an Export as code download contains for `ant apply`**

**Export as code** is the Claude Console option for downloading an agent you built there. The download includes a `claude-lock.json` of its own. That lockfile is how `ant apply`, the `ant` CLI command (1.30.0 or later) that syncs Claude API resources with files, knows which resources it manages. Because the lockfile is present, applying the download updates the resources built in the Console. Without a lockfile entry, `ant apply` can't adopt an existing agent and would create a second one.